After a successful pilot, an IT program manager at a utility must warn leadership about what could stall a company-wide rollout of AI systems. The 2026 State of AI Agents Report, based on a survey by Anthropic and the research firm Material of over 500 technical leaders, names three primary challenges to scaling AI agents. Integration with existing systems came first at 46%. Data access and quality followed at 42%. Change management needs came third at 39%. The manager can structure the warning around those three, noting that two concern technology and data while the third concerns managing organizational change. Anthropic published the figures on December 9, 2025.